A used-car marketplace pulls make, model and mileage out of sellers' free-form ads. Some ads never mention mileage, yet the records contain plausible numbers. The developer added "return null if mileage is missing" to the prompt, and the problem persisted.

With structured outputs or strict tool use on Claude Sonnet 5.6, a required value that the input text lacks can lead the model to invent one or to miss the schema. A prompt instruction alone doesn't fix this; the schema itself must permit `null`. One way is a `{"type": "null"}` branch in `anyOf`:

```json
"mileage": {
  "anyOf": [{ "type": "integer" }, { "type": "null" }]
}
```

Every field that an ad might omit needs the same treatment. A response that fails to match can end with the stop reason `schema_enforcement_failed`, or with an error on Amazon Bedrock.